Reading debug output from a freshly cloned research chat app, a backend engineer keeps seeing long identifiers split by colons and wants to know what each part means.

The app is the Chat SDK × Claude Managed Agents quickstart (`managed-agents/chat-sdk` in anthropics/claude-quickstarts). It pairs Vercel's Chat SDK, which owns the chat surface, with Claude Managed Agents, which runs the agent server-side. Every browser conversation in it is a DM on a durable thread, and the thread ID has this format:

```
web:{userId}:{conversationId}
```

The `conversationId` part is a Managed Agents session ID, copied verbatim. A session is the persistent server-side record that holds the research for one conversation, so the last segment tells the engineer exactly which session a conversation's messages land in.